Content at its minimum or maximum, the longer strings of international text, a slow connection and data that is missing are four situations that a developer handoff should address, according to Anthropic's design plugin. They are listed under "Edge Cases" among the things to include in a handoff. The list belongs to the `design-handoff` skill, published in the anthropics/knowledge-work-plugins repository on GitHub.